**"Test the tunnel with a tool call" as the last step of a change**

"Test the tunnel with a tool call" is the step that follows a deployed change to a Claude Enterprise MCP tunnel. It applies after a deploy with Helm, Argo CD, `kubectl apply` (including Kustomize) or Docker Compose. One exception exists: when the steps of another procedure sent the operator to apply the change, the apply-a-change steps don't call for the test.